A climbing gym's agent proposes new wall routes on Claude Managed Agents. The developer wrote her loop with no pause between requests, assuming each call would sit open until the agent did something. Her logs show calls finishing instantly, back to back.

That is normal behavior. `GET /v1/sessions/{id}/events` is an ordinary paginated GET and not a long-poll, so it answers immediately. It takes the query parameters `page` and `limit`, and `limit` defaults to 1000:

```
GET /v1/sessions/{id}/events?limit=1000
```

For real-time delivery, she wants `GET /v1/sessions/{id}/events/stream`, the long-lived Server-Sent Events endpoint.

The reverse symptom has a meaning too. If the paginated call ever hangs after the headers arrive, she has likely hit the `/events/stream` URL by mistake, or there is a server-side stall. That is something to report, and she should not treat it as a client-configuration problem.